Resources for AI ingestion is a group of two items that the Claude Platform documentation offers alongside its learning resources. AI ingestion means that an AI model takes in the material. The first item, the API primer for Claude ingestion, is a concise API guide meant for Claude. The second, llms.txt, is a documentation index optimized for LLMs (large language models).